Make one comparison before clicking **Add** for a Google Cloud KMS key that will act as your customer-managed encryption key (CMEK). The check is the same in the Claude Console for Claude Platform and in claude.ai for Claude Enterprise, where the addition is permanent. It comes ahead of pasting the full resource name into **Key resource name**: confirm that your key has the label that the dialog box displays as **Organization label**.